**Agents have a `version`, I noticed. Can I name it when I start a session for my MCP-connected agent? (Claude Managed Agents, Ruby gem)**

Yes. In place of the bare ID string, give `agent:` a typed hash that holds both the ID and the version:

```ruby
session = client.beta.sessions.create(
  agent: {type: "agent", id: agent.id, version: agent.version},
  environment_id: environment.id,
  async_tools: {type: "enabled"},
  vault_ids: [vault.id]
)
```

The hash has three keys: `type` set to `"agent"`, `id`, and `version`. The shorter `agent: agent.id` is also accepted by this beta call. Since your agent declares an MCP server, keep `vault_ids:` in the request, because the vault supplies the credentials for that server's URL. The agent has to exist before the session is created, so make it once with `client.beta.agents.create` and store what you need.